`stopReason` is an optional string on MCP's `CreateMessageResult`, the reply to `sampling/createMessage`. It gives the reason sampling stopped, if that is known. Model Context Protocol version 2026-07-28, in which the result type is deprecated, lists four standard values:

- `"endTurn"`: the assistant's turn ended naturally.
- `"stopSequence"`: a stop sequence was encountered.
- `"maxTokens"`: the maximum token limit was reached.
- `"toolUse"`: the model wants to use one or more tools.

The field is an open string, so provider-specific reasons can appear as well.